Defining a policy bundle once and reusing it in many places is the reason that @Claude has identity profiles. The mechanism gives a bundle of policy a name so that it can be applied again without being rebuilt. The definition appears in `config-guide`, the reference skill of the Claude Code plugin `claude-tag-troubleshoot` in `anthropics/claude-tag-plugins` on GitHub, which helps people set up and debug the @Claude chat agent. Its wording for an identity profile is "a named, reusable bundle of policy."